Section 8.4.2, "Unanticipated Problem Reporting", is part of the clinical trial protocol template bundled with the clinical-trial-protocol skill in Anthropic's anthropics/healthcare GitHub repository. The template is an NIH/FDA suggested format for Phase 2 and 3 trials. Section 8.4.2 addresses the responsibilities that investigators have for reporting unanticipated problems, abbreviated UPs. Its instructions ask the protocol writer to describe the procedures for reporting UPs, including the timeframes that apply.